Before a renewal negotiation, a buyer has to compare the signed contract with the proposed one and build an argument from usage numbers and comparable quotes. In Claude Cowork, that structure does not have to be designed from scratch: one skill already diffs the two versions into a redline table and converts usage and comparables into leverage. That skill is `/vendor-review`, part of the Operations plugin, and its wider job is vendor evaluation covering cost, risk, and a recommendation.